# Design note: typed recipes from a Python agent

**Context.** Our recipe app runs an agent on the Python Claude Agent SDK. The agent searches the web for a recipe, and the app displays the result.

**Problem.** With a prose reply, all parsing falls to us. We would have to locate the title, convert a phrase like "15 minutes" into the number 15, tell ingredients apart from instructions, and absorb formatting differences between responses.

**Decision.** We use structured outputs. We state the exact shape we want as a JSON Schema, a description of fields and their types, and receive validated JSON with values such as `"prep_time_minutes": 15`. The research is unaffected: the agent may still use whichever tools it needs across several turns, and the matching JSON arrives at the end.

**Interface.** The schema travels in the `output_format` argument of `ClaudeAgentOptions`, and we read the messages with `async for`. This first version covers the name and the times.

```python
from claude_agent_sdk import query, ClaudeAgentOptions, ResultMessage

schema = {
    "type": "object",
    "properties": {
        "name": {"type": "string"},
        "prep_time_minutes": {"type": "number"},
        "cook_time_minutes": {"type": "number"},
    },
    "required": ["name"],
}


async def find_recipe():
    try:
        async for message in query(
            prompt="Find a chocolate chip cookie recipe",
            options=ClaudeAgentOptions(
                output_format={"type": "json_schema", "schema": schema}
            ),
        ):
            if (
                isinstance(message, ResultMessage)
                and not message.is_error
                and message.structured_output
            ):
                print(message.structured_output)
    except Exception as error:
        print(f"Session ended with an error: {error}")
```

**Next step.** The hand-written dictionary gives us validated JSON. For full type safety we can define the schema with Pydantic and work with strongly typed objects. A TypeScript project would use Zod for the same purpose.